**How to Track Claude Code Spend on Google Cloud**

Anthropic's article on Claude Code costs on Google Cloud holds that cost per task is the most important metric, since price per token leaves the picture incomplete. Tracking usage is how that metric gets monitored and analyzed. These steps combine Google Cloud's billing tools with Claude Code's own telemetry.

**1. Separate the costs.** Use Google Cloud's per-project billing to host a dedicated project for Claude Code.

**2. Add billing thresholds.** Billing budgets and alerts send a notification when actual spend crosses a threshold that you define. To enforce a service-level budget, Google Cloud has spend caps, a Preview capability, and such a cap can be lifted manually.

**3. Export billing data.** Google Cloud Billing exports to BigQuery can be filtered to Claude SKUs by model and token type. Claude spend then appears next to the rest of your cloud and AI spend.

**4. Collect telemetry.** Claude Code's OpenTelemetry metrics and events report usage and estimated cost, split by skill, plugin, agent and MCP server. Send them over OpenTelemetry Protocol (OTLP) to a tool you already run, such as Google Cloud Monitoring.

**5. Pick a route for the telemetry.** One option is an OpenTelemetry collector. The other is to have the data relayed by the Claude apps gateway, the self-hosted service that runs between Claude Code and Claude on Google Cloud, which centralizes the OpenTelemetry configuration.

**6. Point developers to their own view.** Inside Claude Code, developers see what they have spent and receive usage warnings before reaching a limit.

Note that the cost figure in the telemetry of step 4 is an estimate.